**Still on Claude Opus 4.1, I know, I know. Are there steps for Claude Opus 5.6 that only someone this far back needs?**

Two migration steps are specific to Claude Opus 4.1. One is the text editor tool: update it if you use an earlier version. The other is a stop reason. Your code that reads `stop_reason` should handle the value `model_context_window_exceeded`.

These come on top of the steps that Claude Opus 4.1 shares with other older models when moving to Claude Opus 5.6. Those include replacing thinking budgets with an effort level, removing sampling parameters, removing prefilled assistant turns, and replacing forced tool use with `auto`.